Chat tags in the Compliance API are delivered as an object named `tags`, which both List chats and Get chat messages include for a claude.ai chat. Every key in the object is a tag's key, and its value is whatever that tag holds right now:

```json
{"cost_code": "CC-4410"}
```

Users set these tags themselves, and they can do so on chats that are not part of a project. The Compliance API's chat endpoints serve Claude Enterprise organizations only, and tagging is further limited to Enterprise organizations that are eligible for it.